Wanting to tighten access, a developer at a bakery chain edits the list of tool hosts that the ordering agent may reach. The list already held `tools.example.com`, and she adds `tools.example.com:7443` beneath it. After the restart, the self-hosted Claude Managed Agents server doesn't come up.

The cause is in `mcp.allowed_hostnames`, the list of exact hostnames of MCP servers (tool servers for agents) that the server can connect to. A host can appear there in one of two forms. Written alone, it allows every port on that host. Written as `host:port`, it allows one port, and each further port needs its own entry. The server refuses to start when one host is listed both ways.

Since her goal is narrower access, she deletes the bare `tools.example.com` line and keeps `tools.example.com:7443`. The same setting is available as `CMA_MCP__ALLOWED_HOSTNAMES`.